Every month, the head of a translation agency forwards the Claude Team plan invoice by hand to the accounts mailbox and to an outside accountant. He would like the invoices to reach both without passing through him.

A Claude Team plan organization can change the email address that receives invoices, or add further billing email addresses, by contacting Anthropic's Support team. Two conditions apply. An organization Owner must authorize any change to the billing address. When the request adds invoice recipients, the account Owner must also be copied on it.

If the office assistant writes to Support to ask for the accounts mailbox and the accountant to be added, she therefore copies the account Owner. Once the request is approved, all future invoices are sent to the new email address or addresses, and the monthly forwarding can stop.